A `404` from `POST /v1/organizations/webhooks` on the Claude API does not necessarily mean the path is wrong. One cause is that Anthropic has not yet turned on organization webhook endpoints, a beta feature it enables for each organization, for the organization making the call. The other cause is a missing beta header, in which case the API answers as though the operation were not there at all. The header to check for is `anthropic-beta` with the value `webhooks-2026-10-07`.